**Can I keep a cut-off reply instead of throwing it away? My agent with the advisor tool hit `max_tokens` partway through a long answer.**

That depends on whether the truncated assistant turn contains a `tool_use` block. If it has none, you may leave it in `messages` and add a new user message to continue the response. If it has one, remove the turn from `messages` and retry with a higher `max_tokens`. Dropping and retrying is also fine in the first case.

Avoid re-sending the request with the truncated turn as the final message. The Messages API treats a trailing assistant message like that as a prefill, and Claude 4.6 and later models reject prefill. Anthropic's example loop for the advisor tool (beta, header `advisor-tool-2026-03-01`) exits on `max_tokens` and leaves this recovery to your code.